**Is this error about a document or a file?**

A translation agency's developer mirrors the style guides that linguists add to Claude projects. The error log shows a "not found" for one item, and the developer is unsure which troubleshooting path applies, since the mirror handles several kinds of project content.

The ID prefix decides it. The Compliance API's project-document-not-found error, a 404 with type `not_found_error`, covers text project documents, whose IDs look like `claude_proj_doc_...`. It means that the document ID does not exist or that the document has been deleted.

Project files are outside this error. A missing `claude_proj_file_...` ID returns a separate body, `No file is found with the provided id.`, and each save gives such a file a new ID. For either kind, the project's current contents can be listed with:

```text
GET /v1/compliance/apps/projects/{project_id}/attachments
```